A math tutoring app gives short hints on easy questions and long worked solutions on hard ones. Its developer froze every request setting at the values from turn one, assuming that any change would cost the reasoning Claude had built up about the student's mistakes.

The freeze can be lifted. With preserved thinking on the Claude API, a replayed thinking block faces a prefix check that asks whether the conversation before it is unchanged. Today that compared prefix excludes these settings:

- `max_tokens`, `temperature` and other sampling parameters
- `tool_choice`, `stop_sequences` and `stream`
- `metadata` and `service_tier`
- `output_config`, including effort
- the `thinking` configuration itself

The app can raise `max_tokens` and effort for a hard proof, then lower them for the next quick hint, and the prefix check still passes.